# Which archive request fits your platform?

The beta Archive Agent operation for Managed Agents is an HTTP POST ending in `/v1/agents/$AGENT_ID/archive`. The host and the credentials depend on where you reach Claude. All three variants below send `anthropic-version: 2026-10-21` and `anthropic-beta: managed-agents-2026-04-01`.

| Platform | Credential in the example | Workspace ID in the example |
|---|---|---|
| Claude API | `Authorization: Bearer $ANTHROPIC_API_KEY` | not sent |
| Claude Platform on AWS | AWS SigV4 signature | `anthropic-workspace-id` header |
| Google Cloud (Anthropic managed) | bearer token printed by `gcloud` | URL path |

**If you hold an Anthropic API key,** post to `https://api.anthropic.com/v1/agents/$AGENT_ID/archive` with no body and add `Content-Length: 0`.

**If you use Claude Platform on AWS,** the address includes your region: `https://aws-external-anthropic.$AWS_REGION.api.aws/v1/agents/$AGENT_ID/archive`. Send `anthropic-workspace-id: $ANTHROPIC_AWS_WORKSPACE_ID`, and sign the request with AWS credentials in place of a bearer key:

```bash
--aws-sigv4 "aws:amz:$AWS_REGION:aws-external-anthropic" \
--user "$AWS_ACCESS_KEY_ID:$AWS_SECRET_ACCESS_KEY" \
-H "x-amz-security-token: $AWS_SESSION_TOKEN"
```

**If you use Google Cloud (Anthropic managed),** both the project and the workspace ID go into the path, ahead of `/invoke`:

```
https://claude.googleapis.com/v1/projects/$ANTHROPIC_GOOGLE_CLOUD_PROJECT/locations/global/workspaces/$ANTHROPIC_GOOGLE_CLOUD_WORKSPACE_ID/invoke/v1/agents/$AGENT_ID/archive
```

The token there comes from the `gcloud` command line: `Authorization: Bearer $(gcloud auth application-default print-access-token)`. This variant also sends `Content-Length: 0`.